A front-end developer, Arjun, is building a seating-chart screen that his theater's Model Context Protocol (MCP) server will hand to AI host applications. He is unsure which format to build it in and what content type to label it with.

MCP Apps is the optional MCP extension for such interfaces, and its initial specification, described in SEP-1865 (created 2025-11-21), focuses on HTML resources with this content type:

```
text/html;profile=mcp-app
```

Arjun should write the chart as HTML and declare it as a UI resource under the `ui://` URI scheme with that type. The proposal started with HTML because it is universally supported, has the simplest security model (a standard iframe sandbox) and allows screenshot or preview generation. It left room for other formats in future extensions. The current MCP specification and changelog reflect any later changes; SEP-1865 does not.